# Comparing two workflows: `agent-builder.yml` and `stop-agent-on-close.yml`

In Anthropic's archived `riv2025-long-horizon-coding-agent-demo`, a coding agent hosted on AWS Bedrock AgentCore, these two GitHub Actions workflows each contain four hardcoded values that the project's LEARNINGS.md marks as must-fix. The values overlap in kind but sit in different places.

| Kind of value | `agent-builder.yml` | `stop-agent-on-close.yml` |
|---|---|---|
| Top-level region | `env.AWS_REGION` is `us-east-1` | `env.AWS_REGION` is `us-east-1` |
| Runtime ID | Top-level `env.AGENTCORE_AGENT_ID` | Fallback of `os.environ.get('AGENTCORE_AGENT_ID', ...)` |
| Runtime ARN with account number and region | `--agent-arn` flag of the `invoke_agent.py` call | `AGENT_ARN` string in the inline Python script |
| Second region literal | `--region us-east-1` on the same call | `region_name='us-east-1'` in the boto3 client |

The builder's ARN and second region are command-line flags, while three of the stop workflow's values are inside Python code. Changing the top-level region alone does not repair `stop-agent-on-close.yml`, because its boto3 client ignores `env.AWS_REGION` and uses its own string. Its runtime ID also behaves differently: `AGENTCORE_AGENT_ID` is passed as an environment variable, but the default used in its absence is the original runtime ID.

For the stop workflow, LEARNINGS.md prescribes passing `AWS_ACCOUNT_ID` and `AWS_REGION` to the Python step as `env:` vars and removing the fallback, so that a missing agent ID fails loudly. The script then assembles the ARN (the AWS identifier of the runtime) from three environment variables:

```python
AGENT_ARN = f"arn:aws:bedrock-agentcore:{os.environ['AWS_REGION']}:{os.environ['AWS_ACCOUNT_ID']}:runtime/{os.environ['AGENTCORE_AGENT_ID']}"
```

Finally, `boto3.client('bedrock-agentcore', region_name='us-east-1')` changes to take its region from `os.environ['AWS_REGION']`.